**`MCP_SANDBOX_FULL_ADDRESS` and `MCP_APP_ORIGIN_FULL_ADDRESS`**

`MCP_SANDBOX_FULL_ADDRESS` gives the MCP Inspector the public address of its MCP Apps sandbox when it runs behind TLS or a reverse proxy. The default, `http://<bind host>:6275`, is blocked as mixed content by an `https://` page. Apps that declare `_meta.ui.domain` additionally need `MCP_APP_ORIGIN_FULL_ADDRESS`.

```
MCP_SANDBOX_FULL_ADDRESS=https://inspector-sandbox.example.com/sandbox
MCP_APP_ORIGIN_FULL_ADDRESS=https://inspector-apps.example.com
```

Each address needs its own hostname or port, and one that shares the Inspector's origin is refused.